Luis wrote an approval step for his Model Context Protocol server, and when a reviewer's confirmation arrives twice his code throws an error. MCP Tasks, the extension he uses for operations that pause for input, defines how a server treats these answers in its `tasks/update` handler.

A task that needs input lists its questions in `inputRequests`. The client replies through `tasks/update` with `inputResponses`, which are keyed to those outstanding requests. The server accepts them and acknowledges with an empty result. Responses for unknown keys, or for keys that have already been satisfied, are ignored. For Luis, the first confirmation matches an outstanding key and is applied, while the duplicate refers to an already-satisfied key and should be ignored, with no error raised over it.